**Diagnosing why Claude can't connect to an MCP server**

When a custom connector in Claude fails to connect, the developer of the MCP (Model Context Protocol) server works from two sources of evidence. The first is logging on the developer's own side, where infrastructure logs can reveal things like `403 Forbidden` responses that the application never generated. The second is a tool that can exercise the auth flow and check protocol compliance by talking to the server directly, which is the MCP Inspector.